**I'm writing a parser for Claude API user profiles. What does the top level of a Get User Profile response look like?**

The example 200 response from `GET /v1/user_profiles/{user_profile_id}` has eleven top-level fields: `id`, `access_type`, `created_at`, `enforcement_actions`, `enforcement_status`, `external_user_details`, `metadata`, `name`, `programs`, `type` and `updated_at`.

In that example, `type` is `"user_profile"`, `access_type` is `"application"`, `enforcement_status` is `"unrestricted"` and `enforcement_actions` is an empty array. With the nested objects `external_user_details` and `programs` left out, it reads:

```json
{
  "id": "uprof_011CZkZCu8hGbp5mYRQgUmz9",
  "access_type": "application",
  "created_at": "2026-03-15T10:00:00Z",
  "enforcement_actions": [],
  "enforcement_status": "unrestricted",
  "metadata": {},
  "name": "Example User",
  "type": "user_profile",
  "updated_at": "2026-03-15T10:00:00Z"
}
```

These values come from one sample profile.